**Sixteen methods behind the commerce-agents merchant agent**

Eight methods for reading data and eight for managing changes make up the abstract interface of the reference merchant agent in anthropics/commerce-agents. On the change side there are five `stage_*` methods plus `get_pending_changes`, `apply_change` and `discard_change`. On the read side, three methods cover performance, two the catalog, two inventory and order health, and one pricing. Defaults are supplied for `get_merchant_context`, `get_analysis_schema` and `execute_analysis_query`. These 16 abstract methods belong to `MerchantBackend` in `merchant_agent/backend.py`.